Zofia administers build machines running NixOS, where packages are managed differently, and she wants Claude's GitHub workflow to use programs she has already provided.

Claude Code Action accepts custom executables through two inputs, `path_to_claude_code_executable` and `path_to_bun_executable`:

```yaml
- uses: anthropics/claude-code-action@v1
  with:
    anthropic_api_key: ${{ secrets.ANTHROPIC_API_KEY }}
    path_to_claude_code_executable: "/path/to/custom/claude"
```

```yaml
- uses: anthropics/claude-code-action@v1
  with:
    anthropic_api_key: ${{ secrets.ANTHROPIC_API_KEY }}
    path_to_bun_executable: "/path/to/custom/bun"
```

Common uses are Nix/NixOS environments, Docker containers with pre-installed executables, custom build environments with specific version requirements, and debugging issues with particular versions.

When custom paths are provided, the action skips automatic installation, so Zofia must ensure the executables are available in her GitHub Actions environment. Versions matter too: an older Claude Code version may cause problems if the action uses newer features, and an incompatible Bun version may cause runtime errors.